A mobile game studio wants an agent to update its localization strings overnight. The strings live in a Git repository, and the translators also have a loose glossary spreadsheet. The team runs self-hosted Claude Managed Agents on Kubernetes and has been planning a script to copy files into each sandbox.

On Kubernetes or Docker Compose, there are direct routes for this. To move files in, attach Git repositories to the session. To move files out, have the agent upload them or run:

```bash
git push
```

The glossary can take a second route: on these two platforms you can use the Files API to attach files to a session and to download the session's outputs. The studio can attach the repository for the strings, attach the spreadsheet through the Files API, and tell the agent to push its edits. These routes matter because no API serves the sandbox's working directory, `/workspace`.